Anthropic's forward deployed engineering (FDE) team makes two recommendations about preparing an enterprise agent's launch. The first is to plan the cutover, the switch from the current process to the agent, before go-live, and to include cases already in flight in that plan. The second is to define a rollback trigger specific enough that whoever is on call can act on it without a meeting. Both come from step 12, Plan the rollout, of the team's idea-to-production playbook.